**So Claude splits tracked changes into groups, fine. But how does it decide which edits belong together?**

The docx skill, an example in Anthropic's November 2025 article on creating Skills, suggests several ways to organize batches of 3-10 related tracked changes in a Word document. Claude can group by document section, as in "Batch 1: Section 2 amendments" and "Batch 2: Section 5 updates". It can group by change type, such as date corrections in one batch and party name changes in another. Grouping by complexity means starting with simple text replacements and then tackling complex structural changes. The last option is sequential order or proximity, for example pages 1-3 in the first batch and pages 4-6 in the second.